**Active** tells you that at least one workspace is set to use a customer-owned bucket in Enterprise Frontier Safeguards (beta). The Claude Console shows that label, and for an Amazon S3 bucket the Admin API returns `active` in `status.type`. It differs from **Ready** (`available` in the API), which belongs to a bucket that has been activated but that no workspace uses.